**Decision Guide: Choosing a Research Skill in Keyword Research for Etsy**

The Keyword Research for Etsy plugin in the Claude marketplace contains several research skills, and each one answers a different seller question. Four of them are matched below to the situations that their descriptions name.

**"Is this niche worth it?"** Use niche-report. It studies a product niche on Etsy and covers demand, competition, the leading listings and shops, and ideas for listings. It can draw on a report saved in MakeBox or on a quick free look.

**"What keywords and tags suit my product?"** Use find-keywords. It produces Etsy keywords and tag ideas for a given product. Estimated searches and competing listings come with those ideas when the user is signed in. The skill is intended for research done before a listing is written, or with no listing being written at all.

**"What ranks for this keyword?"** Use learn-from-top-listings. For a search phrase, it shows how the top Etsy listings write their titles and tags and what prices they charge, and it finds words for the seller's own product.

**"Which of these tags is better?"** Use compare-keywords. When a seller pastes in tags or keywords, it compares them by estimated searches and competing listings and says which to keep, which to swap and which to drop.

What the seller starts with points to the skill: a niche leads to niche-report, a product to find-keywords, a search phrase to learn-from-top-listings, and an existing list of tags or keywords to compare-keywords.